# Worked example: stepping a Ruby tool runner by hand

The tool runner, a beta helper in the Claude API SDKs, runs tools when Claude calls them and manages the conversation. In the Ruby SDK you can advance it one turn at a time. This example asks Claude Opus 5.6 about San Francisco and adds a second city after the first turn. `client` is an SDK client, and `GetWeather` is a tool class defined elsewhere.

```ruby
runner = client.beta.messages.tool_runner(
  model: Anthropic::Model::CLAUDE_OPUS_5_6,
  max_tokens: 1024,
  max_iterations: 10,
  tools: [GetWeather.new],
  messages: [{role: "user", content: "What's the weather in San Francisco?"}]
)

message = runner.next_message
puts message.content

runner.feed_messages({role: "user", content: "Also check Boston."})
runner.params.update(max_tokens: 2048)

runner.run_until_finished
```

**Step 1.** `next_message` runs a single turn. When it returns, the assistant message and the tool result are already in `runner.params[:messages]`.

**Step 2.** `feed_messages` injects the follow-up. Its argument is a splat, so pass the message hashes directly and don't wrap them in an array.

**Step 3.** `runner.params.update` changes parameters in place, here doubling the output token limit. The limit can be changed during a loop, and depending on the SDK you can also append messages, retry a turn, or edit a tool result before its first send.

**Step 4.** `run_until_finished` completes the loop.

Nothing here takes over the message history, meaning the runner still maintains it. Reassigning `runner.params[:messages]` counts as a takeover only inside an `each_message` or `each_streaming` block.

If the history grows too long, compact it. The Ruby helper for compaction on demand is `compact_before_next_turn`. It needs a beta header, and it makes the runner compact ahead of its next turn.